**Seeing what particular workspaces or user profiles cost**

To limit a Claude API cost report to certain workspaces, list their tagged IDs, which begin with `wrkspc_`, in `workspace_ids[]`. For user profiles, whose tagged IDs begin with `uprof_`, the filter is `user_profile_ids[]`. Neither list can exceed 100 entries. A filter narrows the usage that is counted; separate rows per workspace or profile come from `group_by[]=workspace_id` or `group_by[]=user_profile_id`. All four belong to Get Cost By Dimension, a beta endpoint that is unavailable to organizations with HIPAA readiness enabled.

```http
GET /v1/organizations/analytics/cost?starting_at=2026-09-01T00:00:00Z&workspace_ids[]=wrkspc_...&group_by[]=workspace_id
anthropic-beta: analytics-usage-cost-2026-08-24
```